**`--purpose=encryption` for a Claude CMEK key**

`--purpose=encryption` is the gcloud flag that makes a Google Cloud KMS key a symmetric encrypt/decrypt key, the type used for Claude's customer-managed encryption keys (CMEK). In the Google Cloud console the same key type comes from three selections: Purpose set to Symmetric encrypt/decrypt, Algorithm set to Google symmetric key, and Key material set to Generated key.

```bash
gcloud kms keys create <your-key-name> \
  --project=<your-project-id> \
  --location=<region> \
  --keyring=<your-keyring-name> \
  --purpose=encryption \
  --protection-level=hsm \
  --labels=anthropic-org-<ORGANIZATION_UUID>=true
```